To learn the likely cause of a failed delivery to an Anthropic telemetry destination, consult Anthropic's OpenTelemetry export guide, which covers each error. The failure message itself never includes TLS details, a network address, a header value, or the response body from the endpoint. That message is the `last_error` field under `delivery_health.traces` in the Anthropic Terraform provider's `anthropic_telemetry_destinations` data source.